An IT coordinator supports laptops that run different Claude Code releases, all connected to Google Cloud's Agent Platform. She is drafting one shared configuration that pins regions for four recent models and wants to know how current each installation must be for every line to count.

Claude Code's per-model region override variables arrived in different versions:

| Variable | Model | Added in |
| :- | :- | :- |
| `VERTEX_REGION_CLAUDE_5_5_OPUS` | Claude Opus 5.5 | v2.1.280 |
| `VERTEX_REGION_CLAUDE_5_5_SONNET` | Claude Sonnet 5.5 | v2.1.284 |
| `VERTEX_REGION_CLAUDE_HAIKU_5_5` | Claude Haiku 5.5 | v2.1.293 |
| `VERTEX_REGION_CLAUDE_FABLE_5_2` | Claude Fable 5.2 | v2.1.321 |

Each variable overrides the region for its one model. The Claude Fable 5.2 variable came last, so v2.1.321 is the first release that has all four. A laptop on v2.1.290 has the Opus 5.5 and Sonnet 5.5 variables but predates the Haiku 5.5 and Fable 5.2 ones.